**Q: I've been grabbing `response.content[0]` to get the tool call from a Claude API response. Any reason the Cookbook does something longer?**

The first item may be text. A response that requests a tool can hold a text block ahead of the `tool_use` block, so the Claude Cookbook customer service agent recipe (April 3, 2024) selects by type in Python:

```python
tool_use = next(block for block in response.content if block.type == "tool_use")
tool_name = tool_use.name
tool_input = tool_use.input
```

Be aware that `next(...)` picks only the first `tool_use` block in the response. Besides `name` and `input`, the code uses the block's `id` when it returns the result. An ID from the sample output looks like `toolu_019F9JHokMkJ1dHw5BEh28sA`.